Retrieving procurement documents and transactions from Claude is matched by tools named for each record type. Agreements, invoices, credit memos and change orders have `get_agreement`, `get_invoice`, `get_credit_memo` and `get_change_order`. Item receipts, payouts, cash back, payment terms and products have `get_item_receipt`, `get_payout`, `get_cash_back`, `get_payment_terms` and `get_product`. For attachments there are `get_attachment` and `get_attachment_download_url`. All eleven appear in the tool list of the Zip plugin, the Claude Marketplace integration for the Zip procurement platform.